**Decision guide: how long may a copy-edited part be, and what can be cut?**

Anthropic's Clinical Trial Forecast skill uses a copy-editing prompt that has Claude rewrite one part of a forecast report at a time. These questions settle the length of the rewrite.

**What is the basic target?** The output should be 60–90% of the input's length and is never longer than the input.

**Which hard ceiling applies?** It depends on the part:

| Part | Maximum words |
|---|---|
| Summary | 900 |
| Narrative body ("How the forecast is built") | 3,500, including tables |
| Appendix | 2,500 |
| Chapter | 3,000 |

**What if the input is over its ceiling?** It is cut to the ceiling by three means. Subsections about parameters that move the estimate by less than about 2 percentage points are merged into one short subsection. Restatements and background are dropped. Tables are shortened to their load-bearing rows.

**What is never dropped in that cut?** A headline number, a citation that anchors a headline number, a figure, and any table that grounds a load-bearing step all stay.

**What can always go, and what is protected in general?** Repetition, hedging, throat-clearing and meta-commentary may be removed. The general rule is to remove nothing substantive and to keep the input's numbers, trial names, NCT ids, doses, timepoints, tables, figure references with captions, and citations, with no value or parameter name altered. Adding facts is forbidden, and the editor has no tools.

**What is handed back?** Only `section_markdown`, which is markdown that begins with the same heading as the part that was supplied.